**Q: Vendor MCP versus community MCP. What's the tradeoff in Claude for Manufacturing?**

These are Tiers 1 and 2 of the access ladder, the ranked list of connection paths used by the plugin's custom-connector skill. Both give real-time data over MCP (Model Context Protocol). They differ in cost and ownership.

Tier 1, a vendor-native or hosted MCP that already exists, has no build cost beyond setup, and the vendor maintains it. The catch is that you inherit the vendor's scope exactly, including its limits.

Tier 2, a community or third-party MCP, has a low build cost, since the work is to evaluate it and wire it in. Nobody maintains it unless you fork it, and you own it the moment it breaks.